**Why template `volumeClaimTemplates` are ignored on the direct path**

Volume claim templates placed in a SandboxTemplate never reach a Sandbox that `cma-dispatcher` creates directly for a CMA session, on `v1alpha1` or on `v1beta1`. The GKE add-on's `v1alpha1` SandboxTemplate schema cannot store `volumeClaimTemplates`, whereas the Sandbox schema can, so the dispatcher supplies a `workspace` claim of its own per Sandbox. A `workspace` volume already defined in the template is preserved. To change the 10 GiB default, set `-workspace-claim-size`; to use something other than the cluster's default class, set `-workspace-storage-class`.